The Claude Team plan gives teammates a shared workspace. Anthropic's January 28, 2026 description of the plan names two things that everyone in that workspace can do: collaborate with Claude on projects, and access internal knowledge through connectors. Connectors are the means by which members of the workspace reach their team's internal knowledge while they work with Claude.